# Troubleshooting: preparing earlier Claude work for a second opinion

These problems can come up when you use the "phone a friend" prompt from Claude Academy's discernment toolkit. That prompt has Claude move one step at a time: confirm that email is connected, collect the piece of work, name the expertise needed to judge it, search email for people who have that expertise, and suggest reviewers.

**Claude cannot find the work from an earlier chat.**
Turn on "Search and reference chats" in your settings. Pasting the content into the current conversation also works.

**Your email is not connected.**
The prompt tells Claude to give step-by-step connection instructions and then wait until you say it is done. Keep its instruction "Don't guess at names."

**You are unsure what the last step should produce.**
Expect 2–4 suggested people. Each comes with a one-line reason based on what Claude found in your email, plus a short message that you could send.

**You want to control the outreach yourself.**
The prompt already forbids Claude from contacting anyone and from quoting your emails in the suggested notes. You send the messages.

**You cannot tell where the claims in Claude's output came from.**
Ask for source grounding, in which Claude cites a source for every claim so that you can quickly check what holds up and what needs more research. Send this in the conversation after Claude has generated the output:

```text
For each factual claim in your answer, tell me where it came from. Quote the exact passage from the source and include the link or page number. If a claim comes from your general knowledge, label it "unsourced" so I know what to check first.
```